The manager of a pet food subscription business emailed customers who had stopped ordering, saw some come back, and wants to know whether the email deserves the credit. The merchant agent in Anthropic's commerce-agents repository, used by staff for back-office work, has a marketing-campaigns skill that reads return according to the campaign's shape.

For acquisition, aimed at people who have not bought before, Claude is told to compare attributed revenue against spend. For a retention send like this email, the measure is what the audience did afterwards against its usual rate. That comparison needs a baseline. When the numbers hold no such baseline, the skill tells Claude to say that the send's effect cannot be separated from what the audience would have done anyway. Without the lapsed customers' usual rate, that statement is the answer the manager should get.